To tell Claude which websites an MCP App view will frame, the MCP server lists every `<iframe>` origin, one entry apiece, in metadata on the view's `ui://` resource. That metadata is attached to the content item returned by the `resources/read` handler. For an editor hosted at `https://editor.example.com`, it looks like this:

```json
{"_meta": {"ui": {"csp": {"frameDomains": ["https://editor.example.com"]}}}}
```

The field that holds the list is `_meta.ui.csp.frameDomains`. A listed site loads only once Claude allows its origin for the connector.